Avoiding constant false alarms is the reason given to the user at the start of setup for the Regulatory Counsel Plugin (regulatory-legal, in anthropics/claude-for-legal). Regulators produce some movement every day, so a monitor that reported all of it would be "crying wolf." To prevent that, Claude is told to promise that it will watch the user's regulators and flag movement, and to say that it first has to learn what actually matters to that person. This opening is scripted in the plugin's cold-start-interview skill.